**Q: I've clicked all over Analytics in Claude for Government and can't find who's about to hit their 5-hour limit. I also assumed I could point our usage records at our own collector from there. What am I missing?**

Neither of those lives on the **Analytics** page. To see how close each user is to their 5-hour and 7-day limits, go to the **Users** page and look at the **Usage** bars. Sending usage records to your organization's own collector falls under Compliance and telemetry instead. Analytics answers a different set of questions: it shows your organization's requests, tokens, spend, active users, top users, and credit balance over time.